**Q: Our whole team lives in Google's apps. What can Claude do with them through the Claude Marketplace?**

Three Google plugins appear among the Claude Marketplace's "Most popular" plugins, each connecting one Google app to Claude. The Google Drive plugin searches, reads and uploads files. The Gmail plugin drafts replies, summarizes threads and searches the inbox. The Google Calendar plugin manages a schedule and coordinates meetings. They are listed as three separate plugins, one for files, one for email and one for the calendar. In the marketplace, a plugin is the means of connecting a team's apps, data and tools to Claude.